**Is a zero exit from `ant auth status` proof that my Claude API credentials work?**

No, don't treat it as proof. `ant auth status` in Anthropic's `ant` CLI reports status only, and its exit code should not be scripted against as a health check. A gate like this is the pattern to avoid:

```sh
ant auth status && ./deploy.sh   # not a valid health check
```

The command's value is in what it prints. The CLI can find credentials in several places, including environment variables such as `ANTHROPIC_API_KEY` and profiles saved by `ant auth login`, and the first match wins. `ant auth status` shows which credential source and which profile won, so read it when calls appear to run under the wrong identity.